Any dataset in which some signal screens or sorts a population can be tested for whether that signal predicts anything. Hiring data is one case: records of candidates, their interview scores, the decisions made and the outcomes that followed. Saved as CSV or XLSX and attached to a conversation in Claude, such a file is the optional input from which Claude Opus 5.5 builds a signal-audit workbook, a spreadsheet examining which criteria predict success.